The downtime record contract of Anthropic's claude-for-manufacturing plugin does not change when no CMMS (maintenance management system) connector is live. The fields `maintenance_wo`, for the maintenance ticket, and `cited_work_orders`, for maintenance work orders supporting the leading cause, are populated from exported maintenance history rather than live tickets. The boolean `pm_adjustment_proposed`, which records whether a PM (preventive maintenance) plan change was drafted, may be false because the current PM interval was not readable.